While Claude thinks, a streamed response can carry no readable content, a readable summary of the thinking, or brief notes on progress between tool calls. The notes exist only on some models, and on some models the summary turns up only once thinking has ended. A developer picks among these three outputs with one setting on the Claude API: the `display` field of the thinking configuration. Not every model offers the same values or starts from the same default.